**Dependency bumps are eating my week. What does Claude Managed Agents offer for an agent that edits code hosted on GitHub?**

GitHub access from a Claude Managed Agents session comes in two parts. The first is repository mounting: a session can have repositories mounted in its sandbox, the environment where the agent's tools run, which puts your code within the agent's reach. The second is the GitHub MCP server, which the session can use for pull requests. A dependency-bump job maps onto both: the agent works on the files in the mounted repository, and it turns to the GitHub MCP server for the pull request side of the work.